**Checking the effort level from a hook (Python Agent SDK)**

A value such as `{"level": "high"}` in the input of a Python Agent SDK hook callback is the effort level at the time the hook runs. The SDK types that value as `HookEffort` and stores it under the key `effort`. That key belongs to `BaseHookInput`, so any hook input type can carry it, but it is optional and code should check for it before use.

```python
def log_effort(hook_input):
    effort = hook_input.get("effort")
    if effort is not None:
        print(effort)  # for example {"level": "high"}
```